# Five assumptions to unlearn about Managed Agents web tools

Developers who know the Messages API web search and web fetch server tools often bring these expectations to `web_search` and `web_fetch` in Claude Managed Agents (`agent_toolset_20260401`).

**"The same field names mean the same options."** `allowed_domains` and `blocked_domains` are shared vocabulary, but Managed Agents caps a list at 64 entries and refuses paths on `web_fetch` domains. It offers no `max_uses`, `citations` or `cache_control`. Settings you used to send per request are configured once on the agent:

```json
{
  "type": "agent_toolset_20260401",
  "configs": [
    {
      "type": "web_fetch",
      "name": "web_fetch",
      "enabled": true,
      "allowed_domains": ["example.com"],
      "max_content_tokens": 50000
    }
  ]
}
```

**"Listing `www.example.com` covers the site."** It does not cover `example.com`, since `www.` is an ordinary subdomain. The bare entry above covers itself, `www.example.com` and `docs.example.com`.

**"One subdomain implies its siblings."** `docs.example.com` matches neither `api.example.com` nor the parent domain.

**"In multiagent sessions, every setting merges."** Domain lists combine across the coordinator and the roster agents it calls, but `max_content_tokens` (the cap on fetched text) and `user_location` (the approximate search location) do not. One value is chosen: the agent's own first, its caller's next, the coordinator's last. Roster entries of `{"type": "self"}` follow the coordinator.

**"The grader can look things up online."** The outcome grader runs without `web_search` and `web_fetch`, whatever the agent enables.